Two different dates appear on a hand-written request to Claude Managed Agents, and each belongs to its own header. `2026-10-21` is the API version, sent as `anthropic-version: 2026-10-21`. `2026-04-01` is part of the beta name, sent as `anthropic-beta: managed-agents-2026-04-01`. The other two headers carry no date: the API key travels in `x-api-key: $ANTHROPIC_API_KEY`, and the JSON body is declared with `Content-Type: application/json`. Together these make the four headers of a raw HTTP call, such as one sent with cURL.